Marek keeps an inventory of the tools that his company's developers use, and for each one he writes down any outside address that it talks to. A colleague has asked to use Dx Winforms, the DevExpress plugin in the Claude marketplace that provides skills for DevExpress WinForms, and Marek needs to fill in that column.

The "What's included" list for Dx Winforms gives him the entry. Alongside skills such as `devexpress-winforms-charts` and `devexpress-winforms-layout`, the plugin includes an item named Dxdocs, which connects to `api.devexpress.com`. Marek records the plugin as Dx Winforms, its maker as DevExpress, the connecting component as Dxdocs, and the host as `api.devexpress.com`.